**Zoom recording re-transcription**

Zoom recording re-transcription is the third variant listed in the Scribe Transcription Pipeline use case of the partner-built Zoom plugin for Claude, after fast mode and batch mode. It has two steps. The Zoom REST API is used to download or export the recording files, and those files are then fed into Zoom AI Services Scribe so that they are transcribed with the developer's own transcript settings.